# Design Note: What Goes on the Agent and What Goes on the Session for MCP

Claude Managed Agents divides an MCP server integration between two objects. The agent, created once with `client.beta.agents.create` in the TypeScript SDK and reused by ID, names the server and includes its tools. The session, created with `client.beta.sessions.create`, supplies the credentials.

**Agent side, part one: the declaration.** The `mcp_servers` array holds one entry per server, with a `type` of `"url"`, a `name` and a `url`.

**Agent side, part two: the toolset.** An `mcp_toolset` entry in `tools` includes the server's tools, and its `mcp_server_name` repeats the declared `name`. The built-in toolset, `agent_toolset_20260401`, can share the same array.

```typescript
const agent = await client.beta.agents.create({
  name: "MCP Agent",
  model: "claude-opus-5-6",
  mcp_servers: [
    { type: "url", name: "my-tools", url: "https://my-mcp-server.example.com/sse" },
  ],
  tools: [
    {
      type: "agent_toolset_20260401",
      default_config: { enabled: true, permission_policy: { type: "auto" } },
      configs: [
        { name: "web_fetch", enabled: false },
        { name: "web_search", enabled: false },
      ],
    },
    { type: "mcp_toolset", mcp_server_name: "my-tools" },
  ],
});
```

In this configuration, `default_config` switches the built-in tools on under the `auto` permission policy, and the two `configs` entries switch `web_fetch` and `web_search` back off.

**Session side: authentication.** No credential appears in the `mcp_servers` entry. Credentials for MCP server URLs are kept in a vault, and the session attaches that vault by ID:

```typescript
const session = await client.beta.sessions.create({
  agent: agent.id,
  environment_id: environment.id,
  async_tools: { type: "enabled" },
  vault_ids: [vault.id],
});
```

Both `environment` and `vault` must already exist when this call runs.